One or two differentiators, the ones that matter most, is the number a company should claim when it positions a product; claiming too many is a mistake. Four other mistakes go with it: defining yourself against a rival instead of for what the customer needs, speaking in category jargon that customers themselves do not use, leading with features instead of outcomes, and shifting position so often that the market gets confused. Together these five make up "Positioning Pitfalls to Avoid" in the competitive-brief skill of Anthropic's marketing plugin.